A freelance developer is building an interview tool for a podcast producer. Guests join a Zoom meeting embedded in the tool. The producer wants two things: the spoken words as text while the interview is running, and a full written record with a summary once it ends. The developer searches the Zoom Meeting SDK for a call that returns the text and finds nothing.

The Zoom plugin's meeting-sdk reference on AI Companion, part of anthropics/knowledge-work-plugins, explains the gap: the Meeting SDK gives no transcript access. Transcripts come from two other Zoom surfaces, and timing decides between them. RTMS is the one for real-time transcript access. The Zoom REST API is the one for meeting summaries and transcripts after the meeting.

The producer's request therefore needs both. The live text comes from RTMS, and the record and summary come from the REST API afterward.